A support team lead rates Claude's replies often in Claude for Work, sometimes a dozen times a week. Lately he has wondered whether the people studying those ratings see them tied to his account, and whether one thumbs down pulls in everything else he has discussed with Claude.

For feedback given with the thumbs up/down button in its commercial products, Anthropic de-links the feedback from user and customer IDs before Anthropic uses it. Anthropic also does not combine the feedback with the user's other conversations with Claude, so his unrated chats are not joined to the one he flagged.

The rated conversation itself is still kept in full. Anthropic stores the entire related conversation, including content, custom styles, conversation preferences and model settings, in its secured back-end for up to 5 years, and may use the feedback to train its AI models as permitted under applicable laws.